# Glossary: the content of a flagged-message read

These terms appear when you read a flagged message with the Safety Cases API, a beta part of the Compliance API.

**Flagged message.** A message that a Safety Case from Anthropic lists for your team to investigate.

**`content_expires_at`.** The message's expiry time, at most 28 days after the message's own `created_at`. For example, a message created at `2026-11-23T17:58:12.482913Z` showed `2026-12-21T17:58:12.482913Z`. Readability can end earlier, and leaving the Safety Case open doesn't postpone it. Save each message as soon as its case arrives.

**`details`.** The object in a `compliance_review_item` that describes the message. Its fields are `type` (for example `message`), `message_id`, `model`, `content`, and `content_unavailable_reason`.

**`details.content`.** The stored exchange, with a type such as `create_message`. It holds a `request` and a `response`, and the latter is `null` when no response was stored.

**Stored content.** A modified version of the original, not an exact copy. Anthropic takes out thinking blocks, redacts MCP server tokens, and cuts some URLs to their host. Images and documents can come back as resized images or a placeholder.

**Transcript file.** A file for a message that Anthropic writes to a workspace's Case bucket, if the workspace has one.

**Session ID (Claude Platform).** The identifier of the session behind a message from Anthropic's Claude Managed Agents service. Read it from `details.content` as you would from a Transcript file. Reads of some of these messages return a 404 error. In that case, take the ID from the Transcript file in the workspace's Case bucket.